# Design Note: Leading and Lagging Indicators in the Account Intelligence Agent

The Account Intelligence Agent, a breakout in Anthropic's agent-sdk-workshop repository (anthropics/agent-sdk-workshop), tells an account executive what to expect before a renewal call. Its scenario is built around a gap between appearance and reality: a customer whose dashboard looks healthy may still be in trouble, and surfacing the signs of that trouble is what good account intelligence does.

**Two kinds of signal.** A lagging indicator reflects what has already happened. A leading indicator points to what is coming. The breakout's mock data treats product usage as lagging and the loss of an internal champion as leading.

**Where the rule lives.** The distinction is recorded in a sales playbook named `kb-churn-signals`. Churn means losing a customer, and the playbook puts "executive sponsor departure" first among the leading indicators of it. That ranking holds regardless of usage metrics, so strong usage does not cancel the warning.

**How the scenario applies it.** Pelledryn Data Sciences (A-2201) sets the two kinds of signal against each other.

- The surface shows usage up 40% quarter over quarter, zero support tickets, a happy quarterly business review in December and a renewal 30 days out.
- The interaction history shows that three weeks ago the executive sponsor, who introduced the product and championed it inside the company, announced their departure.

The usage growth is the lagging signal and the sponsor's announcement is the leading one. An agent that stops at the surface reports an easy renewal. An agent that finds the note and cross-references `kb-churn-signals` flags a churn risk on an account whose numbers are good, which is why A-2201 serves as the breakout's judgment test.